Customer eligibility for Enterprise Frontier Safeguards (EFS), in beta for customer traffic, is normally settled in three steps on paths that require it. The company serving Claude checks each customer's eligibility on its own systems. It then marks that customer's user profile as eligible, a user profile being the API record that tells one customer's requests apart from others. Anthropic approves or declines it last. These steps don't apply if Anthropic told the company that its customers apply directly.